**Why would showing a judge two outputs at once beat grading each one and taking the difference? Mathematically it seems like the same information.**

It differs because of what model judges do well. They are better at answering "which of these two is better" than at placing a single output on an absolute scale. Subtracting two independent scores relies on the weaker skill twice, while a pairwise comparison (the judge reads the input and both outputs, then picks one) asks the easier question directly.

For a Claude app eval, this means pairwise judging tends to be more accurate than score-and-subtract when the quality criteria are fuzzy. It is a tendency tied to that condition. When there is no baseline, or you need an absolute number per case, a pointwise rubric that scores one output is still the right tool.